Claude Sonnet 5.5 had its prompt cache read price cut in half by Anthropic. A cache read is the retrieval of tokens already stored in the prompt cache, and on Claude Sonnet 5.5 it now costs $0.10 per million tokens, down from $0.20 per million tokens. The $0.10 figure belongs to Claude Sonnet 5.5 specifically. Cache read prices differ by model, so this rate should not be assumed for other Claude models.